Under 30 minutes is the time Anthropic gives for a non-developer to create and test a first Agent Skill, which packages domain expertise in files that an agent can access and apply. The claim covers product managers, analysts and domain experts across disciplines. It depends on using a tool that walks them through the process interactively, and that tool is called skill-creator.